# Pull request description: add a signature check for Claude Enterprise MCP tunnel releases

**Why.** Anthropic's release workflow signs three artifacts under `us-docker.pkg.dev/anthropic-public-registry`: the Helm chart `charts/tunnel`, the proxy image `images/tunnel-gateway`, and `images/tunnel-client`. Neither Helm, Argo CD, nor Docker looks at those signatures, so we have to run the check ourselves ahead of every install and upgrade.

**What this adds.** A block for bash or zsh that needs cosign 3 or later. It stores the signer flags in `"$@"`, then checks the signature and the provenance of each digest inside a subshell.

```bash
(
  set -- \
    --certificate-identity-regexp '^https://github\.com/anthropics/(mcp-gateway|tunnel)/\.github/workflows/publish\.yml@refs/heads/main$' \
    --certificate-oidc-issuer https://token.actions.githubusercontent.com
  for REF in \
    us-docker.pkg.dev/anthropic-public-registry/charts/tunnel@<chart-digest> \
    us-docker.pkg.dev/anthropic-public-registry/images/tunnel-gateway@<gateway-digest> \
    us-docker.pkg.dev/anthropic-public-registry/images/tunnel-client@<client-digest>
  do
    cosign verify "$@" "$REF" > /dev/null &&
      cosign verify-attestation --type slsaprovenance1 "$@" "$REF" > /dev/null &&
      echo "Verified $REF" || exit 1
  done
)
```

**Inputs.** Fill the placeholders from the MCP tunnel releases page, which lists the chart version and three digests starting with `sha256:`. The change deliberately doesn't look digests up in the registry, because an older release that was signed would pass as well. Should the signing identity change, that same page supplies the replacement for `--certificate-identity-regexp`.

**Pass condition.** The output must contain three `Verified` lines. We then deploy by those digests, and a team that uses a private registry copies the release into it. Any smaller count means the release is not deployed.

**For reviewers.** Please compare the identity pattern and the issuer URL character by character.